Copy-and-paste is failing a developer at a recruiting agency. She named her candidate-search assistant's Helm install `talent-link`, yet each repair command she finds refers to a different name.

The repair commands for a Claude Enterprise MCP tunnel follow defaults that hold unless a step says otherwise. On Helm, they use `values.yaml` and the name `mcp-tunnel`. On Docker Compose, they run in the install's deployment directory. An install with another install name uses that name in place of `mcp-tunnel` in every step and command, including those on linked pages. For her install, `helm history mcp-tunnel -n mcp-tunnel` becomes:

```bash
helm history talent-link -n talent-link
```

A colleague who manages a different install through Kustomize has a related rule. Users of Argo CD or `kubectl apply`, Kustomize included, follow the Helm instructions wherever their tool has none of its own.